Who secures the sandbox for an agent on Claude Managed Agents (beta)? The answer follows from where the agent's tools run. If Anthropic is to handle it, the option to choose is a cloud environment. A team prepared to take on isolation as well as hardening can run the tools itself, and that option is called a self-hosted sandbox. Moving between the two does not shorten or lengthen session history retention, and it leaves the compliance coverage of Managed Agents untouched.